**`GIT_SSL_CAINFO` for Anthropic-managed git**

`GIT_SSL_CAINFO` should be set to the proxy's CA file when a Claude Code self-hosted runner uses Anthropic-managed git behind a proxy that inspects TLS. The Claude Code 2.1.345 notes (December 10, 2026) listed this as a breaking change in effect since 2.1.283, and explained that `GIT_SSL_NO_VERIFY` may no longer be enough.